An IT program manager is sequencing an AI rollout and assumes the chat tool must come first, with coding tools later. Cox Communications took the opposite order. In Anthropic's June 25, 2026 Q&A, Head of AI Eric Pace said the company did an enterprise rollout of Claude Code "before we ever gave anyone access to Chat or Cowork." Cowork lets Claude access local files and complete tasks autonomously for non-technical knowledge work. Pace explained that many employees were already building their own agents on other platforms. When told that Cox also had Claude Code, they rebuilt those workflows in it and started handing the hardest tasks off to richer environments that Claude could help them build.